Log storage is filling up at a design agency, so the operations manager stops collecting Claude's long replies. An hour later, replies still arrive from a cloud task that a copywriter has been working in all afternoon.

This is expected in Cowork's OpenTelemetry monitoring (Team and Enterprise plans). The manager cleared **Claude's responses**, one of the **Content capture** checkboxes that decide what events carry beyond metadata. For chats and Cowork cloud sessions that already started, a later save takes effect only after the session or chat next stops running, not while it stays in use.

From that point, the copywriter's session carries only content that the saved selection still includes. Clearing a checkbox removes that content, and selecting the same checkbox again brings it back. The checkboxes aren't available to every organization yet.